# Comparing the MCP controls changed in Claude Desktop v6.28899.2

An administrator shaping MCP approvals had four levers after the 2026-11-19 release.

**To remove prompts centrally**, use `allow` in `orgPluginSettings[].tools[].permission` or in the `toolPolicy` of a `policy-only` entry in `managedMcpServers`. It cleared the prompt for a plugin's MCP server that Claude Code runs, provided the plugin came from `allowedPluginMarketplaces`, and only in Chat and Cowork's Manually approve mode, including scheduled tasks. It needed the exact server name and applied to that name across every such plugin. A `"*"` entry reached write tools, a wildcard `ask` or `blocked` won over it, and existing `allow` values took effect on update. Other settings could still leave the prompt in place.

**To stop lasting user approvals**, set `mcpPersistentAlwaysAllowEnabled` to `false`. This removed "Allow for all tasks" from tools of a plugin's remote MCP server that Claude Code runs. Claude also asked again before reading or acting on a private-network site saved for the built-in browser, although opening the site needed no approval.

**To keep those user approvals out of scheduled work**, set `mcpScheduledTaskApprovalLifetimeDays`. At any value, 0 included, "Allow for all tasks" on such a tool did not cover scheduled Cowork tasks. With the key unset it covered them, unless `mcpPersistentAlwaysAllowEnabled` was `false`. Unsetting the key later did not widen choices made while it was set.

**To keep personal duplicates off**, list the server in `managedMcpServers` or an organization plugin. A person's server from an extension or `claude_desktop_config.json` with the same or a similar name (`Acme-Tools` and `acme_tools`, `acme` and `acme (prod)`) stayed off.